**My executor restarts numbering at `ref_1` on every `read_page` call, which keeps the code simple. Any downside with Claude's browser use tool?**

A serious one: renumbering silently invalidates references that Claude still holds. In the browser use tool (`browser_toolset_20260801`), element references are the tags such as `ref_3` that your executor attaches to `read_page` and `find` output. Each belongs to the tab that produced it and remains valid until that tab navigates or its DOM changes materially.

Claude may therefore send back a reference from an earlier read. If `ref_3` meant the search box then and your second read reassigned it to a link, the action no longer goes where Claude intended. Keep a mapping per tab, and leave references you have already issued unchanged until that tab navigates.